Ines does search optimization for a chain of bicycle shops. Each month she checks where the site ranks, which rivals are gaining and who has started linking to it, and she also glances at Bing and at page speed. She pays for Ahrefs and would like to question that data from Claude.

The seo-tools skill in the Windsor.ai for Web Analytics plugin reads SEO tool and webmaster data through Windsor.ai. From Semrush, Ahrefs, SE Ranking and Serpstat it reads rankings, keywords, backlinks (links from other sites) and competitors. It also reads Bing Webmaster Tools search performance and PageSpeed Insights data. For Ines, the Ahrefs rankings, competitors and backlinks, the Bing figures and the speed data all fall under this single skill.